Nine headings organize a rapid legal report on a developing situation, moving from what is known toward what remains open. Situation Summary comes first, followed by Timeline and Immediate Legal Considerations. Relevant Agreements, Internal Response and Key Contacts take the fourth, fifth and sixth places. The last three are Recommended Immediate Actions, Information Gaps and Sources Checked. That sequence is the incident brief layout defined by the `/brief` skill in the legal plugin of Anthropic's knowledge-work-plugins repository.